**`requires_action` as a stop reason**

`requires_action` is the `stop_reason.type` on a `session.status_idle` event when a Claude Managed Agents (beta) session has nothing else to do and a call is still waiting. The accompanying `stop_reason.event_ids` array supplies the IDs of the calls waiting on you. The array is mixed: custom tool calls that need a custom tool result appear there too. Send a `user.tool_confirmation` only for entries whose `evaluated_permission` is `ask`. In sessions with async tools, this idle event might never come.